**Q: Long Claude Desktop conversations die with an error once they pass our provider's limit. Shouldn't the app summarize and try again? Our LLM gateway replaces upstream errors with its own friendlier text, if that matters.**

It matters. Through an LLM gateway, a Claude Desktop session assumes a context window from the model ID and the model picker entry. When the gateway or the provider accepts less than that assumed window, requests past the real limit fail.

After such a failure, the session compacts (summarizes the conversation so far) and retries only when the provider's too-long error reaches it unchanged. A gateway that rewrites the error prevents that recovery, so configure yours to forward errors unchanged. You can also set the auto-compact window so that sessions compact earlier.